Several messages can go to Claude Opus 5.6 in one asynchronous submission from Python. First create an `anthropic.Anthropic()` client, then give each message its own label and parameters, collect them in a list, and hand that list over in a single call. In the Anthropic Python SDK, the wrapper is `Request`, the parameters type is `MessageCreateParamsNonStreaming`, and the call is `client.messages.batches.create` on the Message Batches API.

```python
import anthropic
from anthropic.types.message_create_params import MessageCreateParamsNonStreaming
from anthropic.types.messages.batch_create_params import Request

client = anthropic.Anthropic()

texts = {"my-first-request": "Hello, world", "my-second-request": "Hi again, friend"}
batch_requests = [
    Request(
        custom_id=label,
        params=MessageCreateParamsNonStreaming(
            model="claude-opus-5-6",
            max_tokens=1024,
            messages=[{"role": "user", "content": text}],
        ),
    )
    for label, text in texts.items()
]
print(client.messages.batches.create(requests=batch_requests))
```